The earnings command is part of the equity-research vertical plugin in Anthropic's GitHub repository anthropics/financial-services, defined in `plugins/vertical-plugins/equity-research/commands/earnings.md`. It analyzes a company's quarterly earnings and creates a professional equity research earnings update report. Its front matter states the purpose and the expected arguments, a company and a quarter:

```
---
description: Analyze quarterly earnings and create an earnings update report
argument-hint: "[company name or ticker] [quarter, e.g. Q3 2024]"
---
```